An engineering manager notices new spending caps on her team's Claude Code usage. She cannot tell whether an administrator capped particular developers or set one default for the whole workspace.

The Compliance API activity feed distinguishes the two cases. At `GET /v1/compliance/activities`, the activity `workspace_member_spend_limit_created` records the creation of a Claude Code spend limit, and it covers both per-member limits and workspace-default limits. The optional `account_id` field separates them. For a limit on one person, it holds that user's tagged ID. For a workspace-wide default, it is null.

So she asks for the feed filtered with `activity_types[]=workspace_member_spend_limit_created` and sorts the entries into those with a user ID and those with a null `account_id`. A report that discards rows lacking a user would drop exactly the workspace defaults she is asking about.